**I never divided my eval into train and test. What do I report at the end?**

Report the whole-set delta: the score over all eval cases at the winning version compared with the score over all cases at the baseline. Label that result **directional**.

Ordinarily, hill-climbing a Claude-powered app ends with a test-score delta as its headline, measured on cases kept apart from the ones you read while making changes. A run without a train/test split has no such separate number, so the whole set stands in for it. The directional label tells readers to expect less from the figure, since you were tuning on the same cases you scored on.